Covering all the plugin marketplace repositories of one GitHub owner doesn't require naming each repository in Claude Code's managed settings. An administrator can write a single `github` entry with an asterisk in place of the repository name, following the pattern `"<owner>/*"`, and this is called an owner wildcard. Two limits apply. Claude Code must be at v2.1.223 or newer, and the entry must sit in either the `strictKnownMarketplaces` allowlist or the `blockedMarketplaces` blocklist, because the pattern works nowhere else.